**I want to update one plugin's installation setting for a dozen RBAC Groups. Firing all the requests in parallel should be quickest, shouldn't it?**

Send them one at a time instead. When several installation-setting writes for the same Plugin reach the Plugins API (Claude Enterprise organizations only) at the same moment, the server works through them one after another, and it can answer some with `503` rather than applying them. A loop that waits for each `POST /v1/organizations/plugins/{plugin_id}/installation_settings/{target}` call to finish before starting the next follows the intended pattern. The advice applies per Plugin, so different targets on one Plugin still count as writes for that same Plugin. A write that did get this `503` is safe to send again after a second or two.